**We only notice a broken refresh token when someone complains that the agent lost access. I assumed `vault_credential.archived` would warn us, but it stays quiet.**

That event reports archival, whether of the credential itself or of its vault. The one you want is `vault_credential.refresh_failed`. Claude Managed Agents sends this webhook (beta) when an `mcp_oauth` credential stored in a vault cannot be refreshed, and it has two triggers: the refresh token is invalid, or the OAuth server returned an irrecoverable error.

Add the type to your endpoint's subscriptions, because an endpoint receives only the events it's subscribed to. The delivery gives you the event `type` and `id`, so use a `GET` call to look up the credential before alerting its owner.